**How to build filtered query strings for the Spend Limits API by hand**

Scripts that call the Claude Enterprise Spend Limits API without an SDK have to assemble list filters and cursors themselves.

1. **Write one pair per value.** List parameters use bracket notation: the parameter name, then `[]`, repeated for every value. Two user IDs look like this:

   ```text
   user_ids[]=user_01AbCdEfGh&user_ids[]=user_01JkLmNoPq
   ```

   If an HTTP library serializes arrays for you, print the final URL and confirm that it matches this form.

2. **Freeze the filters.** Build the filter portion once, before the first request, and reuse it for every page. A pagination cursor is tied to the filters that produced it. Changing `user_ids[]`, `period[]`, `status[]` or `actor_ids[]` and then sending the earlier cursor returns a 400 with the message "cursor does not match current query parameters".

3. **Handle late additions as a new sequence.** When a third user has to be included halfway through, drop the `page` parameter and begin again from the first page with the new filters.

4. **Attach the headers every time.** The `anthropic-version` header is required on each request, including follow-up pages. The Enterprise Admin API key goes in `x-api-key`, and `GET` endpoints need the `read:spend_limits` scope.

5. **Log failures usefully.** Error responses use the standard Claude API error shape. Record the `request_id` from the body, and quote it when contacting support.